**Q: I assume the CAISey demo in Claude for Financial Advisors ends with the citation list, and I'd have to hunt for the thread in CAIS myself?**

It doesn't end there. In the onboarding example, where Claude shows a new advisor an answer from CAISey (CAIS's assistant), the plugin tells Claude to follow the citations with the session link. The link's address is to be given whole, and Claude presents it as the place where the advisor can read the thread in CAIS with its sources. The order is the answer with its bracketed numbers, then the citations under it, then the session link.